To keep push notifications short, a developer of a sports-score app set a very small `max_tokens` on each Messages API call. With Claude Haiku 5.5, some calls come back with no text, and the response shows `stop_reason: "max_tokens"`.

The limit is being used up before the answer begins. Claude Haiku 5.5 runs adaptive thinking by default, so it can reason before it writes, even when the request has no `thinking` field. That thinking counts toward `max_tokens`. Under a tight limit, the request can stop before any notification text appears.

Two fixes are available. The developer can raise `max_tokens` so that the limit has room for thinking as well as the reply. Alternatively, he can pick a lower level for `output_config.effort`, the setting that controls how much the model thinks. At a lower level, Claude Haiku 5.5 thinks less and can skip thinking altogether on simpler requests.